Speed and low cost matter when a help desk labels every incoming message as an order question, a refund request or a complaint. Among current Claude models, the one that leads on both speed and cost-effectiveness is Claude Haiku 5.5, which is why it suits ticket routing. Running it at `low` effort covers simple, high-volume work of this kind. A developer using the Anthropic Python SDK names the model once and sends `output_config={"effort": "low"}` with each request:

```python
DEFAULT_MODEL = "claude-haiku-5-5"
```